A manufacturer's IT administrator tracks skill adoption by department, matching rows on team names. After a reorganization removed one team, its history fell out of the report.

The Claude API's Get Skill Usage endpoint (Claude Enterprise plan, `read:analytics` API key) offers a better key when grouped by RBAC group:

```bash
curl -g "https://api.anthropic.com/v1/organizations/analytics/skills?date=2026-09-14&group_by[]=rbac_group_id" \
    -H 'anthropic-version: 2026-10-21' \
    -H "Authorization: Bearer $ANTHROPIC_API_KEY"
```

Rows carry the tagged `rbac_group_id` (`rbac_group_...`, matching the spend-limits API spelling) and, when name resolution is available, `rbac_group_name`. The name is null if the group was deleted or its name could not be resolved, so `rbac_group_id` remains the stable key to match on. A user is attributed to every group held at any point during each covered UTC day, so grouped rows can sum above org-level totals.